**Research and recommend first, edit only on request**

An ambiguous message such as "look at the login code" could mean investigate or could mean fix. If your application should read it as investigate, steer Claude 4.6 and later models or Claude Haiku 4.5 to be less prone to starting implementations immediately and to act only when asked:

```text
<do_not_act_before_instructions>
Do not jump into implementation or change files unless clearly instructed to make
changes. When the user's intent is ambiguous, default to providing information, doing
research, and providing recommendations rather than taking action. Only proceed with
edits, modifications, or implementations when the user explicitly requests them.
</do_not_act_before_instructions>
```

Anthropic offers this `<do_not_act_before_instructions>` block as its sample for conservative action.